Ten minutes before a demo, the developer of a recipe-costing tool spots a tool call in an agent's transcript that he can't explain. Waiting until tomorrow for a second opinion is not an option.

His self-hosted Claude Managed Agents server has risk detection turned on, so Claude already reviews sessions daily. To get a check immediately, he clicks **Run check** in the console on the server.

If the session is flagged, the finding gives him three things: what the agent did, the evidence, and a recommended fix. He can compare that evidence with the odd call and decide what to change. An empty result is weaker proof, because the reviewing model, Claude Haiku 5.5, can miss risky behavior, and checks skip very large sessions.